# Troubleshooting: No Prompts or Responses Appear for Claude Platform

**Symptom.** Your organization is a Claude Platform customer. A security tool connected through the Claude Compliance API shows events, but no prompts or model responses.

**Cause.** This is expected. The Compliance API, which feeds Claude activity to security and compliance platforms, does not offer conversation content for Claude Platform. It supplies activity feed events: admin and system events (member and workspace changes, API key creation, account settings) and resource events (file creation, downloads, skill changes). Chats, uploaded files, and projects are available as conversation content for Claude Enterprise.

**What to do**

*Consider integrations that explicitly cover Claude Platform.* Sumo Logic brings Claude Platform activity logs, as well as Claude Enterprise activity logs, into its Intelligence Operations Platform, where teams get real-time monitoring and automated detection, investigation, and response. Valence Security shows how Claude Platform and Claude Enterprise are used, including users, agents, MCP (Model Context Protocol) servers, connectors, and tools. It then relates that activity to identities and configurations across the wider environment to find risky behavior and remediate exposure.

*Distinguish event tools from content tools.* Vega works from the activity feed. It normalizes the organization's feed to a common security schema, so that Claude audit events can be searched, detected on, alerted on, and investigated beside other telemetry. Teleskope works on content. It scans Claude Enterprise conversations and files for sensitive data already there, helping teams investigate exposure and enforce data security policies.

*Confirm product coverage before choosing.* Strac detects sensitive-data exposure, monitors usage, and generates audit-ready security insights through the Compliance API. Check Strac's and Vega's setup documentation for the Claude products that each one supports.